Someone who has just installed the legal-builder-hub plugin, or who types "get me started" or "what should I install", is the intended user of one skill in that plugin. The same skill also covers a later moment, when an MCP connector has been added or removed and the check of which integrations are available needs to run again. Two optional arguments appear in its argument hint, `--redo` and `--check-integrations`. In Anthropic's repository anthropics/claude-for-legal, this skill is called `cold-start-interview`.